**Shared prefix, slow traffic: which cache setting answers which symptom**

An internal helpdesk built on Claude serves many unrelated chats that open with one common prompt, and quiet spells of ten or fifteen minutes are normal. The common opening calls for an explicit prompt caching breakpoint at the end of that static text, kept free of dynamic content above it; the same placement helps when layers of the prefix are updated at different rates. Quiet spells longer than five minutes call for a keep-alive or the 1-hour TTL. If requests came only twice a day, hours apart, that longer TTL would not bridge them.